**Can Palo Alto Networks tell us what employees share with Claude?**

*I've just inherited AI security at my company, and we're already a Palo Alto Networks customer. Can their tools see Claude?*

Yes, Palo Alto Networks has an integration with the Claude Compliance API, which lets security platforms monitor Claude activity. It enables you to understand what data is being shared with Claude, detect sensitive content and policy violations, identify threats and anomalous behavior, and guide users toward safer AI usage. Note what the API exposes: conversation content such as chats, uploaded files, and projects is available for Claude Enterprise, while Claude Platform provides activity feed events without prompts or model responses. The Palo Alto Networks setup guide has the steps.